# Design note: logs around a Claude apps gateway with spend limits

Two kinds of log outside the gateway's own storage matter when you run spend limits on a Claude apps gateway: access logs that capture admin queries, and the pipeline that keeps cost events.

## Access logs at the proxy or load balancer

The admin endpoint `GET /v1/organizations/spend_limits/effective` reports each principal's cap and spend, and takes its filters in the URL. `user_ids[]` can be repeated and selects principals by OIDC `sub`, the stable user ID from the identity provider. `period[]` can also be repeated and accepts `daily`, `weekly`, or `monthly`. `q` searches the `sub`, last-seen email, and last-seen display name for a substring, ignoring case.

```http
GET /v1/organizations/spend_limits/effective?user_ids[]=robin-0001&period[]=daily&period[]=weekly
```

A fronting proxy or load balancer captures such query strings in its access logs. Four parameters deserve attention: `q=`, `user_ids[]=`, `page=`, and `actor_ids[]=` on the cost report. The `page=` cursor is opaque to callers, yet it contains the last row's identifying values as base64url. If your PII log policy is strict, scrub all four at the proxy or load balancer.

## Cost events in your pipeline

Logging spend by group needs Claude Code v2.1.327 or later on gateway replicas and developers' machines. The gateway's audit log then has a `spend.metered` event for each request that counts toward spend, with fields such as `request_id`, `sub`, `billing_group`, `model`, token counts, and `cents`. A group's cost is the sum of `cents`, an estimate in US cents, across events with the same `billing_group`. Since the gateway doesn't store these events, your log pipeline has to keep them for later totals.